**Worked example: looking up a group and checking its roles**

Suppose a Terraform configuration needs to know which roles are attached to an RBAC (role-based access control) Group in an Anthropic organization. The Anthropic Terraform provider, currently public beta pre-release software, offers the `anthropic_beta_rbac_group` data source for this read. Its single required argument is `rbac_group_id`, a String containing the group's ID, which this example takes from a variable.

```hcl
variable "group_id" {
  type = string
}

data "anthropic_beta_rbac_group" "example" {
  rbac_group_id = var.group_id
}

output "attached_roles" {
  value = data.anthropic_beta_rbac_group.example.role_ids
}
```

The output uses `role_ids`, a List of String holding the RBAC Role IDs attached to the group. Interpreting it takes care, because three results are possible.

1. A list with entries gives the IDs of the attached roles.
2. An empty list contains no role IDs.
3. A `null` value means that role data was temporarily unavailable. It is not the same as an empty list, and the documented response is to retry in order to tell the two apart.

If the result shows that a role is missing from the group, this data source cannot add it. Role attachment is read-only on this API and is managed in the admin settings, so the change has to be made there.